Forty tools live on a bookstore chain's internal stock server, and a developer is designing a translation layer to reshape their schemas for a Claude agent. Little translation is required. In Claude Managed Agents (beta), each Model Context Protocol (MCP) tool becomes one `custom` tool, and the MCP `name`, `description` and `inputSchema` map one to one. In Python:

```python
from typing import Any, cast
from anthropic.types.beta import BetaManagedAgentsCustomToolParams
from mcp import types


def to_custom_tool(tool: types.Tool) -> BetaManagedAgentsCustomToolParams:
    return {
        "type": "custom",
        "name": tool.name,
        "description": tool.description or tool.name,
        "input_schema": cast(Any, tool.inputSchema),
    }
```

The `cast` hands the schema dictionary to the SDK's typed parameter without altering it. A tool lacking a description gets its name in that slot, since the field must be non-empty. This function sets no `permission_policy`, and custom tools default to `always_allow`, so the developer adds a policy to each tool.